**Q: Can I set `auto_raise` on a group's spend limit so that it gets a temporary bump?**

No, for two reasons. In the Claude API's beta organization endpoints, `auto_raise` on a spend limit is read-only, so you can't write it. In addition, only a Claude Enterprise member's per-user limit can have one, so on any other limit the field is `null`.

The field describes an automatic raise, which is set when the member's spend limit increase request is approved automatically. Anthropic reverts the limit some time after the raise's `expires_at`, so don't expect the amount to change at that exact moment. The revert does not happen if the limit is set to a different amount beforehand, because that ends the raise.